**Which CLAUDE.md files load from a package directory**

Launch Claude Code in `packages/api/` and two instruction files load: the repository's root CLAUDE.md and the package's own. A sibling's file, such as `packages/web/CLAUDE.md`, is skipped with no configuration at all. Sessions launched from the repository root are the case where an explicit exclusion is useful. Developers who work that way put `claudeMdExcludes` in `.claude/settings.local.json` at the root, not in the package's settings.